Browsing a catalog and tracking follow-ups are two tasks with their own named tools in the Claude marketplace entry for the incident.io connector. Three tool names start with `catalog_`: `catalog_type_list`, `catalog_entry_list` and `catalog_entry_show`. Four start with `follow_up_`, namely `follow_up_list`, `follow_up_create`, `follow_up_update` and `follow_up_stats`, which makes seven tools across the two groups.